Default status refers to whether a skill provisioned for a Claude Team or Enterprise organization starts out enabled or disabled for users. Owners are advised to consider it carefully. A skill that is broadly useful to most users should be enabled by default, while a specialized skill should be kept disabled by default for the users who don't need it. Individual users cannot delete provisioned skills, though they can toggle them off for their own use.